**Q: Checklist please: what do I need before pointing Claude Code at Claude Models on Google Cloud (Anthropic managed)?**

Have these ready:

* Claude Code v2.1.307 or later
* A Google Cloud project whose account setup for this offering is finished
* The ID of that project
* Your workspace ID, a value that begins with `wrkspc_`
* The `roles/claude.user` IAM role on the project for the Google account or service account that runs Claude Code

The gcloud CLI is conditional. Install it if you plan to sign in with a Google account. If you authenticate with a service account key file instead, you don't need it.